portfolio-check is a read-only health sweep in the Whatagraph Marketing plugin for Claude. In one pass it goes across every client and ad account in Whatagraph, and it returns one table in which the accounts that need attention come first. The plugin's Claude marketplace listing says to use it when the user manages several clients.